Grounded answers and cache savings are compatible on the Claude API, provided caching is aimed at the right level. Cache the top-level document content blocks from which the references are drawn, since the references themselves cannot be cached directly. Citations behave this way because they are sub-content blocks, a category for which Claude prompt caching requires the top-level block to be cached instead. A separate limit applies to text blocks with no content: empty text blocks are not cacheable.